`deleted_with_profile` and `cascade_trigger_credential_id` explain why a destination was removed in the Compliance API activity `ccr_agent_proxy_destination_deleted`. A destination is a server to which a Claude Code agent proxy rule can send a session's allowed outbound requests. `deleted_with_profile` is true when the removal was part of deleting the whole profile that `profile_id` names. `cascade_trigger_credential_id` is set when a cascading DeleteAgentProxyCredential deleted the credential serving as the destination's client TLS credential. At most one of the two fields is set. With both unset, the cause was a direct DeleteAgentProxyDestination call.